NOT_ALLOW_ANONYMOUS_JOIN (`4012`) is the Zoom Meeting SDK for Web error for a disallowed anonymous join. The Zoom plugin for Claude states in its error-code reference that starting March 2, 2026, anonymous joins to external meetings are blocked and a valid OBF or ZAK token must be provided. A companion error, USER_LEVEL_TOKEN_NOT_HAVE_HOST_ZAK_OBF (`4013`), means that token is invalid or missing and should be checked for expiry or malformation. The `4012` response reads:

```json
{
  "meetingStatus": 3,
  "errorCode": 4012,
  "errorMessage": "Anonymous joins are not allowed for this SDK app. Authenticate the Zoom user and provide a ZAK or OBF token."
}
```